On 2026-06-13, a first charter was recorded for a Model Context Protocol (MCP) community group devoted to security. The changelog labeled that entry "Initial charter", and it came before the restructuring of 2026-08-26. The group that the charter covered was the MCP Security Interest Group.